For two days, a developer at a used-car marketplace has hunted for the call that returns the script his agent followed while cleaning up thousands of vehicle listings. He has subscribed to every stream he could find.

No such call exists. In Claude Managed Agents (beta), the agent writes the workflow for a dynamic workflow run itself, and the Claude API returns that workflow on no stream and no endpoint. Two kinds of information are readable instead. The `workflow_run.created` event holds the names and descriptions of the run and its phases. Each thread, the separate context where one agent works, shows what the workflow gave it: the first input as an `agent.thread_message_received` event on the thread's own stream and, for an agent the workflow defined, the `system` on the thread's `agent`.

The text itself comes only from asking the agent, which is a paid turn and yields the agent's copy.